HCLTech joined the Claude Partner Network as a Global Premier partner, as reported in an article dated Oct 21, 2026 on Anthropic's Claude enterprise announcements page. The article said HCLTech would bring Claude into the solutions it provides for banks, hospitals, telecom companies and manufacturers.